**Q: Thrasio's numbers with Assembled Assist?**

Anthropic's case study of Assembled reports that Thrasio automated over 50% of its support tickets with Assembled Assist, the omnichannel AI agent and copilot that relies on Claude. According to the case study, that automation led to nearly $2m in cost savings and a 50% decrease in full resolution time. These figures describe Thrasio alone. The case study gives different results for other Assembled customers, including Honeylove and an unnamed consumer software company.